Every quarter, account director Priya asks Claude for a business review deck and then retypes her color rules and slide order. She has since saved those preferences as a QBR skill, a packaged set of instructions in Claude, but she wonders whether she has to switch it on each time.

She does not. Claude can recognize an existing skill when a request mentions a task related to the skill's name or purpose. Priya simply asks for a quarterly business review, and Claude loads the QBR skill. She can confirm this in Claude's thinking, which shows "Reading QBR skill". The deck then follows her brand guidelines and preferred structure from the start.

On her Team plan, as on Enterprise, an organization Owner controls Skills and the required Code execution and file creation setting in Organization settings > Plugins & skills, on the Policy tab.